**Q: Which companies partner with Anthropic on Claude Data?**

Anthropic named six partners for Claude Data in its November 10, 2026 announcement: Amplitude, Mixpanel, Omni, PostHog, Sigma, and ThoughtSpot. The company said that its partners "include" these six. Claude Data is the product formerly called Claude Dashboards, which became generally available under the new name that day. The partner list is separate from the data tools Anthropic mentioned for asking questions of company data, which were tools like Amazon Redshift, BigQuery, and ClickHouse.